Continue requests on a Claude message thread that was recreated after threshold compaction (beta `compact-2026-01-12`) begin from the `id` of the new thread's first response. The client's own record of the conversation shifts too: it now opens with the `assistant` message containing the `compaction` block, which is the summary of everything earlier. Should a 404 error later require a replay, resend from that message onward.